Hana maintains a research assistant on the Claude API that looks up prices, reviews and shipping times. On certain prompts it fetches them one by one, and each lookup costs another request and response. She wants a clear way to invite grouped lookups.

The Claude Cookbook recipe published March 5, 2025 describes a pattern for this: the batch tool. It is a meta-tool, a tool whose only job is to wrap several invocations of the other tools. Claude fills it with a list of calls, each naming a tool and its arguments. Hana's own code then unpacks that list and executes the calls together. The pattern makes batching explicit and is designed to discourage sequential back-and-forth calling. It remains optional: if Claude already returns every call she needs in one turn, she can leave it out.